**What websites see when Claude browses in Cowork**

A website that Claude visits during a Cowork task sees what looks like traffic from the member's own computer. Steering the session from mobile or from Claude on the web doesn't alter this, since the traffic still leaves from the machine that runs the Claude desktop app. On Team and Enterprise plans, that is how browser use in Cowork works, for the built-in browser and for Claude in Chrome.